**Q: For error handling on the call that removes a service account from a workspace: is there an endpoint-specific error code I should catch, and where in the response would it show up?**

There is one listed code, `sandbox_egress_restricted`, which comes with HTTP status 403. The Remove Workspace From Service Account endpoint in the Claude API's beta organization API (`DELETE /v1/organizations/service_accounts/{service_account_id}/workspaces/{workspace_id}`) gives it in the response body as the value of `error.details.error_code`, so read that field when a 403 arrives.

Your handler should cover more than this code. The endpoint can also return the general HTTP errors that any Claude API method can return, and it returns 400 when the target workspace is archived. A membership that was already removed is not an error and returns 200.